**Q: I'm new to the Zoom Phone API and guessed that emergency service locations would have "emergency" somewhere in their path, like emergency addresses do. Is that right?**

No. The Zoom Phone API manages emergency service locations under the plain path `/phone/locations`. In the Phone endpoint inventory of the partner-built Zoom plugin for Claude (anthropics/knowledge-work-plugins), GET `/phone/locations` lists them (operation ID `listLocations`) and POST `/phone/locations` adds one (`addLocation`).

A single location is addressed as `/phone/locations/{locationId}`. On that path, GET returns its details (`getLocation`), PATCH updates it (`updateLocation`) and DELETE removes it (`deleteLocation`). Emergency addresses are a different tag, with their own path at `/phone/emergency_addresses`.